A setup script for a meeting-notes product stores a Notion key each time it runs. The first run succeeds, and the second fails with a 409.

The script writes to a vault, the credential store of Claude Managed Agents, and sends the same credential twice:

```json
{
  "display_name": "Notion API key for sandbox",
  "auth": {
    "type": "environment_variable",
    "secret_name": "NOTION_API_KEY",
    "secret_value": "ntn_your-secret-here",
    "networking": {
      "type": "limited",
      "allowed_hosts": ["api.notion.com"]
    }
  }
}
```

Each credential has an identifying key that must be unique among the active credentials in its vault. For environment-variable credentials that key is `secret_name`, and for MCP credentials it is `mcp_server_url`. A duplicate of either returns a 409.

Here `NOTION_API_KEY` is already taken. If the script only means to refresh the secret, it should update the existing credential, since secret values can be updated. Archiving the old credential also frees the name.